A strict parser in a catering-menu planner throws an exception whenever a customer's record holds a value outside its hard-coded list. One surprise entry stops the whole sync of which caterers pay for their own Claude usage.

The record comes from the Linked billing status check, `GET /v1/user_profiles/{id}`. It's part of Claude Platform OAuth, a Beta Service whose endpoints, parameters, and behavior can change, so give the parser two fallbacks. Treat `connection_status` as unknown when it's `null` or when its `type` is one you don't recognize. Treat an unrecognized `last_revoked_reason.type` as `other`. In Python, with the recognized values passed in by the caller:

```python
def status_label(connection_status, recognized):
    if connection_status is None or connection_status["type"] not in recognized:
        return "unknown"
    return connection_status["type"]

def reason_label(last_revoked_reason, recognized):
    t = last_revoked_reason["type"]
    return t if t in recognized else "other"
```

With these in place, the sync records the odd caterer as unknown and continues.